**Creating Versus Reading in the xTiles Plugin for Claude**

The xTiles plugin in the Claude marketplace lists 24 tools, all starting with `xtiles_`, that span projects, views, tiles, planners, tasks, workflows, collections, page layouts and users. The two largest groups work in opposite directions: six tools create content from Markdown, and eight find or read content. The table sets them side by side by object.

| Object | Create from Markdown | Find or read |
|---|---|---|
| Project | `xtiles_create_project_from_markdown` | `xtiles_list_projects`, `xtiles_search_projects`, `xtiles_get_project_content` |
| View | `xtiles_create_view_from_markdown` | `xtiles_get_view_content`, `xtiles_get_view_content_with_project` |
| Tiles in a view | `xtiles_create_tiles_from_markdown_by_view`, `xtiles_create_tiles_from_markdown_in_view` | No tool with "tiles" as its object |
| Planner | `xtiles_create_tiles_from_markdown_in_my_planner`, `xtiles_create_tiles_from_markdown_in_project_planner` | `xtiles_get_planner_content` |
| Collection | None listed | `xtiles_get_collection_content` |
| Page layout | None listed | `xtiles_get_page_layout` |

Four of the six creation tools produce tiles, and their names differ only in the ending: `by_view`, `in_view`, `in_my_planner` and `in_project_planner`. Collections and page layouts each appear once, in a `get` tool.

Workflows and users also have only lookup verbs in their tool names. For workflows, the plugin offers `xtiles_list_workflows` and `xtiles_get_workflow`. For users, it offers `xtiles_get_current_user`, `xtiles_get_user_timezone` and `xtiles_search_users`. These five, added to the six Markdown tools and the eight finding and reading tools, account for 19 of the 24. The remaining five tools deal with tasks.